A board meeting may call for a workbook to explore, slides to present and a short list of headline findings. One upload of program data and one prompt are enough to request all three in the Claude app, with code execution and file creation turned on. The sample workbook in Claude Academy's program data example holds an executive dashboard, the underlying data with filters and frozen headers, a satisfaction analysis, learning outcomes and a quarterly comparison. Claude delivers it as an .xlsx file next to a .pptx deck.